**Q: I heard that Law&Company's Claude-based legal assistant reached about one in five lawyers in South Korea in its first half year. Is that right?**

Yes, going by Anthropic's case study on Law&Company. SuperLawyer, the company's AI legal assistant powered by Claude, attracted 6,000 users within 180 days, and the case study says that figure equals 20% of South Korea's practicing lawyers. One in five is therefore an accurate way to put it, and 180 days is roughly six months. The number counts users the product attracted during that window. How many of them paid is reported separately, as a 60.2% free-to-paid conversion rate.